One codebase may run on an Azure VM, on App Service and in an AKS pod with Entra Workload Identity, and each of those obtains Microsoft Entra tokens differently. If the workload already depends on the Azure Identity client library, the library can select the correct endpoint everywhere. For Claude API federation, ask for the scope `api://<APP_ID>/.default` (built from the audience app registration's client ID) and pass the token to the Anthropic SDK's identity token provider. The credential to request it from is `DefaultAzureCredential`.